**Briefing: the Pinata plugin in the Claude marketplace**

Pinata is one of the plugins listed in the Claude marketplace on claude.com, at https://claude.com/marketplace/plugins/pinata. The listing describes it in a single line: "Upload, share and manage files on Pinata from Claude: the Pinata MCP server plus the pinata skill".

*What it does.* The plugin is about files kept on Pinata. Its description names three actions: uploading files, sharing them and managing them. A user carries out all three from Claude.

*What it contains.* Two components make up the plugin. One is the Pinata MCP server, and the other is a skill whose name is written in lowercase, pinata. They come together under one plugin listing.

*Who is behind it.* The listing credits the plugin as "Made by Pinata", so Pinata is both the maker of the plugin and the place where the files are handled. Anthropic's name appears in a different role: the listing carries the label "Anthropic verified". The two statements answer separate questions, since the credit identifies the maker and the label gives the plugin's verification status.